The `seo-ai-visibility` skill's catalog refresh, from Anthropic's Small Business plugin, calls image alt text "an accessibility requirement first and a search benefit second." Alt text is therefore written to describe the image for someone who cannot see it, not to carry sales keywords. The skill contrasts a bad and a good version for a furnace filter:

```
Bad:   MERV 13 filter buy online best price
Good:  White pleated furnace filter, front view, showing the 20x25x1 size
       printed on the cardboard frame
```